Kenji administers Claude for a retail chain on an Enterprise plan. The merchandising team needs a pricing plugin from the first day, but store managers and the rest of head office have no use for it, and he doesn't want it cluttering their view.

Group overrides in the organization's plugin marketplace fit this need. A marketplace gives each plugin an organization-wide preference: Installed by default, Available to install, Required, or Not available. On Enterprise plans, admins can override those preferences for specific groups, for example auto-installing a plugin for one team while hiding it from everyone else. Kenji can set the pricing plugin to **Not available**, which hides it from members, and then override that preference for the merchandising group so the plugin is installed for them automatically.